A birdwatching app is getting a Claude agent described only as "handle assorted chores for the team." Since a chore might someday involve looking up a species online, the developer leans toward granting internet lookups from the start.

For Claude Managed Agents (beta `managed-agents-2026-04-01`), a vague possibility is not enough. The `agent_toolset_20260401` toolset includes `web_fetch` and `web_search`, and each has an `enabled` flag in the toolset's `configs` array. A flag is set to `true` only when the job as described needs the web. General-purpose or open-ended jobs, like this one, keep both off:

```json
"configs": [
  { "name": "web_fetch", "enabled": false },
  { "name": "web_search", "enabled": false }
]
```

If the team later defines a job such as "search for and read published migration reports," that description does need the web, and setting `enabled` to `true` on the tools it needs switches them on.